**Twenty tool calls in a row with thinking on: at what point should I worry about the cache?**

*Long Claude agent loops, occasional human input.*

The tool calls themselves are fine. As long as user messages contain only tool results, the prompt cache remains valid. The moment to watch is when a user block that isn't a tool result arrives, such as a typed reply, because the outcome depends on the model.

Claude Opus 4.5 and later Opus models, Claude Sonnet 4.6 and later Sonnet models, Claude Haiku 5.5, and every Claude Fable and Claude Mythos model keep prior thinking blocks by default, so the cache holds. Other models strip all previous thinking blocks from context at that point, which invalidates the cache.